**Where in a Managed Agents deployment is the instruction to the agent stored? I can't find a `prompt` field.**

Look at `initial_events`. In the Claude Managed Agents beta, a deployment binds an agent to what it needs to run autonomously, and initial events are one of those pieces. The field is an array of events, and one such event is a user message with `type` set to `"user.message"`. Its `content` is itself an array, here holding a single text block:

```json
"initial_events": [
  {
    "type": "user.message",
    "content": [
      {
        "type": "text",
        "text": "Compile yesterday's orders into report.md."
      }
    ]
  }
]
```

This example comes from a deployment named "Daily order report," and the task wording sits in the `text` field of the content block.